Picture an agent whose definition lives in a Git repository and reaches the Claude API through a GitHub Actions job, while the program that needs to run it is a backend service. The job uses `ant apply` (CLI 1.30.0 or later) to create and update the agent from its file, but the service isn't bound to the command line. It can start a Claude Managed Agents session, the thing that runs an agent, with a Claude SDK. An engineer trying the same agent from a shell can start a session with the `ant` CLI instead.